**Error: "`resources` are not supported with self-hosted environments"**

This message accompanies the 400 error that Claude Managed Agents (beta) returns when a session on a self-hosted environment, one whose tools run on your infrastructure, includes a `file` or `github_repository` resource:

```text
Environment env_... is a self-hosted environment. `resources` are not supported with self-hosted environments.
```

The wording covers `resources` in general and never says which type was at fault. Despite the broad phrasing, `memory_store` resources are supported.